**How to read the TechStart Inc Q2 2024 Financial Forecast, step by step**

This walkthrough follows `Q2_2024_Financial_Forecast.md`, a Markdown file kept in the folder `claude_agent_sdk/chief_of_staff_agent/output_reports/` of Anthropic's claude-cookbooks repository on GitHub.

1. **Treat the numbers as illustrations.** TechStart Inc is a fictional example company. The forecast is a sample output report for the Chief of Staff agent example in the Claude Agent SDK recipes, so all amounts below are sample data.
2. **Start with the executive summary and the current position.** The report lists $10,000,000 in cash, a monthly burn rate (cash spent per month) of $500,000, a runway of 20 months and annual recurring revenue of $2,400,000.
3. **Check the projections.** A monthly cash flow table runs from April to June 2024 and ends at $8,500,000. Key financial ratios follow it, including monthly churn of 2.5%.
4. **Look at the plans.** The report shows the impact of two strategic initiatives, hiring 10 engineers and a European expansion, and then gives a Series B fundraising timeline with a $30,000,000 target.
5. **Read the risks with their mitigation strategies.** AWS dependency, for example, is answered by diversifying cloud providers.
6. **Finish with the advice and the score.** Recommendations come as immediate actions for Q2 2024 and a medium-term strategy for Q3-Q4 2024. The overall financial health score is 8.5/10.
7. **Take further questions to the named agent.** The report's last line tells anyone who needs detailed analysis or specific scenarios to consult the financial-analyst agent.